The Intent-Diff Review is the core of Maieutic, the teaching IDE that Paula Vásquez-Henríquez built for the Built with Opus 4.7 hackathon. In it, Claude compares the student's spec, the plain-language description written before coding, against the final code. Claude classifies each divergence as drift, revision or bug. It then surfaces a neutral, non-accusatory question that prompts the student to explain the issue themselves.